**Reading a Flagged Message with the Compliance Review API**

Anthropic's beta Compliance API includes a review area in which an organization can read messages that Anthropic has flagged for it. Such a message is retrieved as a review item. The endpoint that fetches one is called Get Review Item:

```
GET /v1/compliance/review/items/{item_id}
```

The call returns a message that Anthropic flagged for your organization to review, and it includes both the request and the response. One condition affects how the call is made: when the message was recorded with a user profile, the caller sends the ID of that profile in the `anthropic-user-profile-id` header.

Three types in the API answer the questions that a reviewer is likely to ask about an item.

The first question is why the item can be read at all. `BetaComplianceReviewReadReason` gives that answer. It lists one variant, `BetaComplianceReviewSafeguardsReason`, an object with `type: "safeguards_review"`, which means that Anthropic flagged the item for your organization to review.

The second question concerns what was stored. `BetaComplianceReviewMessageContent` is the stored copy of one call, and `BetaComplianceReviewCreateMessageContent` is the single variant listed for it.

The third question arises when content is missing. `BetaComplianceReviewContentUnavailableReason` explains why a message's content isn't returned, and it takes one of two forms: `BetaComplianceReviewContentNotCaptured` or `BetaComplianceReviewStoredCopyUnavailable`.